**Q: A colleague told me to get a `read:analytics` key for Claude cost reporting, but we only have a Claude Console organization. Is that the right thing to ask for?**

That scope belongs to the Claude Enterprise route. The Usage and Cost Analytics API (beta) expects a different credential depending on organization type, and a Claude Console organization authenticates with an Admin API credential. A Console Admin API key is one option. Other Admin API credentials are accepted as well, for example an access token that carries the `org:admin` scope. Either one lets you call `GET /v1/organizations/analytics/usage` and `GET /v1/organizations/analytics/cost`. These Console credentials don't apply on Claude Models on Google Cloud (Anthropic managed) or Claude Platform on AWS, where requests use the platform's own credentials.